How does Docker Compose know to use images from your own registry for an MCP tunnel in Claude Enterprise? Once the verified release has been copied there by digest, you set two variables that tell the tunnel stack which images to run. They are `PROXY_IMAGE` and `TUNNEL_CLIENT_IMAGE`, and both belong in `.env`. This method applies to Docker Compose only, since a Helm install uses chart values for the same purpose. Each upgrade needs the new images copied to your registry beforehand.